**Q: A colleague told me the AGRI connector can add records but has no way to remove them. True?**

Your colleague is mistaken. The agri-mcp.tcit.cl connector, which lets Claude work inside the AGRI cloud farm-management platform, has delete tools. Its Claude marketplace listing includes these four:

- `agri_delete_application_orders`
- `agri_delete_goods_issues`
- `agri_delete_goods_receipts`
- `agri_delete_harvest_tags`

They cover application orders, goods issues, goods receipts and harvest tags, and each has a matching create tool, such as `agri_create_goods_receipts`. The listing says delete tools are marked destructive so that Claude asks before making irreversible changes. Deletions also run with the permissions of the connected AGRI user and are scoped to that user's tenant.